SPIRE Server's `jwt_issuer` setting becomes the `iss` claim of the JWT-SVIDs (signed workload identity tokens) that SPIRE issues. For Workload Identity Federation with the Claude API, it must match the `issuer_url` registered on the Anthropic federation issuer. In `discovery` mode, both are the public URL of the OIDC discovery endpoint.

```text
server {
    trust_domain         = "prod.example.com"
    jwt_issuer           = "https://oidc-discovery.prod.example.com"
    default_jwt_svid_ttl = "5m"
    # ...
}
```

This excerpt of the server configuration has no line for `iat`, the other extra claim Anthropic requires, because SPIRE sets it automatically.